**Q: I'm new to structural analysis. When Binder Gauntlet calls a residue "exposed" or an "interface residue", what exactly does that mean?**

A: Both terms have numeric definitions in the Binder Gauntlet developability descriptors. A residue is "exposed" when its relative accessibility is ≥ 0.20, calculated for the binder alone, without its partner. An "interface residue" is one that loses at least 1 Å² of accessible surface when the partner is present. The first test therefore uses the unbound binder, and the second compares the binder with and without its partner chain. Accessibility is computed with the Shrake–Rupley method and a 1.4 Å probe. The definitions feed descriptors such as the counts of Met and Trp residues that are exposed or sit in the interface.